**How does a Managed Agents coordinator decide which of my agents to call?**

It reads each roster entry's `name` and `description`. The roster is the list of agents that a coordinator may spawn in a Claude Managed Agents (beta) multiagent session, and those two fields are what it chooses from. Write them with the coordinator as the audience: state what the agent is good at and what inputs it should be handed. In the Python SDK:

```python
test_writer = client.beta.agents.create(
    name="Test writer",
    description="Writes and runs tests. Give it the module path, the behavior to pin down, and the test command; it adds test files, runs them, and reports results with output.",
    model="claude-sonnet-5-6",
    system="Write focused tests for the behavior you are given.",
)
```

This description covers the skill, the required inputs and the output.